Thirty pages and 10,000 words are the floors for an equity research initiation report built with the initiating-coverage skill, and the stated ranges top out at 50 pages and 15,000 words. Between 25 and 35 chart images are embedded, alongside 12 to 20 tables, in a Word (DOCX) document whose hyperlinks are clickable. These figures are the output specifications for Task 5, Report Assembly, the last of five tasks in this skill from the anthropics/financial-services repository.